**A search option that works on every inference provider**

Search that runs inside the desktop app does not depend on what the inference provider supports, so it works with any provider that Claude Desktop on third-party (3P) is configured to use. This matters most for Amazon Bedrock, which has no native Web Search for Claude Desktop. The in-app option is the built-in web search. To get it, add the bundled server named `websearch` as an entry in `managedMcpServers`.